**Q: So I asked Claude to call a Zoom tool through the Zoom plugin, and I got back `-32602` and "Can not found tool: ... in this MCP Server". I was sure the tool existed. What's going on?**

Either the tool name is wrong or the call went to the wrong MCP server surface. Those are the two causes given for `-32602` with the message `Can not found tool: ... in this MCP Server` in the MCP error reference of the partner-built Zoom plugin (anthropics/knowledge-work-plugins). Zoom, Zoom Docs and Whiteboard each have a separate MCP server, so check which endpoint you called. The fix is to re-run `tools/list`, which returns the server's tool list, and use the current live tool names for that endpoint.